Showing people plant by plant how to use AI became the job of a former assistant general manager from the Columbus, Kansas, plant, who had been part of the AI breakthrough there. CEO David Humphreys presented the move as a reward, joking that "the prize for winning the pie-eating contest is more pie." Humphreys told Anthropic that ingrained ways of looking things up are the toughest habit to break, and that the larger change is letting AI say what to do. The group this evangelist was leading is the AI Operations Task Force at TAMKO Building Products.